Getting Anthropic's claude-cookbooks research agent running on Modal involves three things: a remote build of the Dockerfile on Modal, a sandbox that runs `serve`, and a printed tunnel URL. The build context matches the one used locally, namely `claude_agent_sdk/`. A single script, `modal_app.py`, does all three when launched from that directory:

```bash
cd claude_agent_sdk/
python hosting/modal/modal_app.py
```